**Making a writable repository read-only in a Claude Tag Bundle**

Lowering a repository from write access to read-only requires both of the Bundle's repository lists. In the Claude Tag API, a beta available to Claude Enterprise organizations only, that means sending the write list `repositories` alongside `read_only_repositories` (`readOnlyRepositories` in Java and PHP, `ReadOnlyRepositories` in C# and Go). A request with just the read-only list, where a newly added entry names a repository the Bundle can write to, fails with status `400`. The entries at fault are in `error.details.repositories`, and leaving them out preserves write access. This failure is reported as `repository_writable`.